**Turning workflows off takes `disabled`, not null**

A developer who wants to stop a Claude Managed Agents agent from starting workflow runs must send `{"type": "disabled"}` for `workflows`. Clearing the key has the opposite result: the default is applied, and the default for workflows is enabled. The rule covers creation through the beta endpoint `POST /v1/agents` (header value `managed-agents-2026-04-01`) as well as updates. It comes from how the `multiagent_20261001` type treats any key sent as `null`, which is to give it its default value.

```json
{"multiagent": {"type": "multiagent_20261001", "workflows": {"type": "disabled"}}}
```